**`claude mcp list` and `claude mcp get` with unapproved servers**

`claude mcp list` and `claude mcp get` changed how they treated unapproved MCP servers from `.mcp.json` in Claude Code 2.1.154 (May 28, 2026). Previously, when their output was piped, the commands auto-approved such servers and connected to them. After the change, they displayed each unapproved server with this status instead:

```text
⏸ Pending approval
```